A product manager at a note-taking startup is pitching her leadership on reusing context between AI requests. Her director asks whether any well-known company has committed to this, and what it hoped to gain.

Anthropic's announcement of prompt caching, the feature that caches frequently used context between API calls, spotlighted Notion. It reported that Notion was adding prompt caching to Claude-powered features of its AI assistant, Notion AI, and said the lower costs and higher speed let Notion optimize internal operations and give its customers a more responsive experience. Simon Last, co-founder at Notion, said: "We're excited to use prompt caching to make Notion AI faster and cheaper, all while maintaining state-of-the-art quality." She can quote that statement as Notion's own account of its goals at the time of the announcement.